Teams whose workloads get their identity from AWS IAM, Google Cloud, GitHub Actions, Kubernetes, Microsoft Entra ID, Okta, or SPIFFE can use short-lived tokens from that provider to reach the Claude API without a long-lived API key. Each of these seven is supported by Workload Identity Federation, Anthropic's feature for authenticating without static keys.